**How to run a budgeted team and confirm that every agent saw the clock**

These steps use `run_team` from the Claude Cookbook notebook "Multi-agent teams under latency pressure and budgets", which needs Python 3.11 or newer, calls the Messages API, and defaults to `claude-fable-5-1` (not fully tested on Claude Opus 5 and earlier models).

1. Start a run with a budget in seconds. The value must be at least 1, and it cannot be combined with `latency_pressure=True`; either mistake raises a `ValueError`.

```python
result = await run_team(question, latency_budget_seconds=600)
print(result["answer"], result["seconds"])
```

2. Know what the function sets up. It creates one `Hub`, the shared inboxes, counts and log, and one `TeamClock` for the lead and all helpers. The clock is displayed only in the pressure and budget arms:

```python
hub, clock = Hub(), TeamClock(budget)
show_clock = latency_pressure or budget is not None
```

A bare `run_team(question)` therefore produces no clock lines.

3. Watch the progress line, which prints every `PROGRESS_EVERY` seconds.

4. Read the returned values: the answer, the wall-clock seconds, tool-call counts per agent, and the complete log.

5. Look through the log for `[clock]` entries. The agent loop calls `stamp_elapsed(messages, clock)` right before each API request and logs the line it added, so every agent should have them. In a budget run they carry two numbers, like `[elapsed 252s / 600s]`.

6. Check the `[task]` entries, which show what each agent was asked. A budget adds no prompt text, so the harness appends nothing about time there; the second clock number is everything an agent is told about the budget. The `[report]` entries mark each helper's delivery to the lead.